A contracts manager at a hotel group submits a supplier's main agreement for review and notices that no price appears anywhere in it. She wonders whether the review can still decide who has to approve the deal.

The vendor-agreement-review skill in Anthropic's commercial-legal plugin describes this arrangement as typical: the MSA, the main agreement, sets the terms, while the Order Form carries the price. When the main agreement states no dollar value, the skill tells Claude to stop and ask for the annual contract value (ACV) before running escalation math or applying dollar thresholds. The prompt it supplies begins: "The MSA itself doesn't state an annual contract value. The Order Form carries the price." It then cites the team's escalation threshold and says, "Before I route this, I need the ACV."